**Where Claude Code sessions without files are counted**

Some Claude Code sessions never touch a file: web searches, chat tools and dashboards are examples. These sessions are grouped in a row labelled "Research & investigation (no project)", while work that happened outside a repo takes the name of its directory. The labels appear in the by-project breakdown of the report generated by the Receipts plugin, whose README notes that the no-project row is the largest one for a lot of people.